**400: the token must be redeemed by continuing the partial response**

A retry of a refused Claude beta Messages API request can repeat the body exactly and still get a 400 stating that the token must be redeemed by continuing the partial response. The fix is to retry with one `assistant` message appended, containing the partial text and the paired server-tool blocks that streamed before the refusal. This restriction covers tokens issued mid-server-tool-loop with continuable partial content: for those, the appended-assistant form is the only way to redeem the `fallback_credit_token`.